**The 0.1.0 dispatcher image on GKE**

The 0.1.0 dispatcher image, part of the `cma-sandboxes` Helm chart's install of self-hosted Claude Managed Agents sandboxes, uses only the `v1alpha1` version of the Agent Sandbox API. On GKE it stops under a newer chart unless `gke.sandboxAPIVersion` is set to `v1alpha1`. A settings file that pins the image digests or sets `image.tag` keeps that old image in place, so those values have to move to the newer release's in the same `helm upgrade` that brings in the newer chart.